# Troubleshooting: `doctor` reports failures for a self-hosted Agent Proxy

**Symptom.** `claude self-hosted-agent-proxy doctor`, the diagnostic command for Claude Code's self-hosted Agent Proxy, prints failing lines. Before you change the proxy, check how and where you ran the command.

**Did you run it from your own login?** Failures are expected there. Run it again as the proxy's account, using the full path of that account's `claude`.

**Does the VM's unit set `SELF_HOSTED_AGENT_PROXY_KEY_FILE`?** The unit is the proxy's systemd service file. If it sets this variable, pass the identical path with `--key-file <path>`.

**Is the VM behind a corporate egress proxy?** When the unit sets `HTTPS_PROXY` or `NO_PROXY`, put the same values under `env` in the proxy account's `~/.claude/settings.json`, a file that `doctor` reads. An egress proxy URL can contain a password, so write the values in your own terminal, keep them off the command line, and leave the file readable only by the proxy's account.

**Is the proxy a Kubernetes pod?** Run `doctor` inside the proxy's container. If the pod can't reach `downloads.claude.ai`, the update-host line fails, and that failure is expected.

**Still unsure?** `doctor` is one of three health checks, all run on the proxy's machine as the proxy's account. Compare its output with the other two: the readiness endpoint at `http://127.0.0.1:8081/readyz`, and the lines in the proxy's log that record forwarded requests.